A Cowork plugin can finish installing while its connectors (MCP servers for external services) remain unconnected. This is expected behavior: selecting a plugin in a marketplace and clicking **Install** neither adds a connector nor signs you in to it. Each included connector has to be added or connected by you after the install, and the place to do so is the plugin's **Connectors** tab.